Mei, an integrations engineer, is asked to get Claude reading Asana project status in company channels through Claude Tag. She starts hunting for an MCP (Model Context Protocol) server address to enter, while a colleague insists that his personal claude.ai connector is the thing to reuse.

Both are looking in the wrong place. The Claude Tag Asana connector calls Asana's HTTP API. It isn't an MCP server, and it isn't a member's personal claude.ai connector. Mei needs a personal access token from a dedicated Asana seat for Claude, entered under **Organization settings > Claude Tag > Claude's connectors** after clicking **Add** and selecting **Asana**. The **Allowed websites** field is preset to `app.asana.com`. Because the connector works through the API, she should also pair it with the Asana plugin from Anthropic's plugin marketplace, so that Claude knows how to call that API.